Crashes that happen with large video frames are the memory issue listed for the Zoom Video SDK on Linux in the troubleshooting guide of the Zoom plugin for Claude. The fix is a single assignment on the SDK's initialization parameters, which switches the raw video data to heap memory mode using the value `ZoomVideoSDKRawDataMemoryModeHeap`:

```cpp
init_params.videoRawDataMemoryMode = ZoomVideoSDKRawDataMemoryModeHeap;
```